Once the last service is out, a QA analyst at a travel company still has a question: did the release actually work as a whole? He is helping write a Claude Code plugin agent and wants a closing check. The example deployment-orchestrator agent in the sample `enterprise-devops` plugin, part of the plugin-structure skill in Anthropic's plugin-dev plugin, puts that check in its Verification phase, which follows execution:

```markdown
4. **Verification Phase**
   - Run smoke tests
   - Validate service integration
   - Check performance metrics
   - Confirm deployment success
```

Verification is the fourth of five phases. The agent runs smoke tests, validates that the services integrate, checks performance metrics and then confirms deployment success. It is separate from the second phase, Validation, whose pre-deployment tests run before anything ships.